**Archiving and the values projects already hold**

Archiving a project tag key or value leaves every Claude project as it was, and the Admin API's beta project tag endpoints go on returning those tags. What changes is new assignment: an archived value can't be set on a project that lacks it. A value that the project already has is a special case. Sending it again always succeeds and alters nothing, whether the value, its tag key or neither is archived.